`meeting:write:sip_dialing` and `meeting:write:admin:sip_dialing` are classic Zoom OAuth scopes in the Meeting group. They share one description, "Get CRC dial string with passcode", and each has a single associated API, Get a meeting SIP URI with passcode. The two names differ only in the `admin` segment. Both are listed in the classic scopes reference of the Zoom plugin for Claude, which takes its content from Zoom's developer documentation on OAuth scopes.